Copying a product's title into other fields fails two separate checks. Image alt text has to exist on each image and describe that picture, so a pasted-in title does not pass. The SEO title and description must likewise differ from the product title, and they also need to be present, unique and within the length limits. Both tests belong to the pass-or-fail product scoring in the catalog refresh of the `seo-ai-visibility` skill, part of Anthropic's Small Business plugin.